# Onboarding memo for a developer joining a project on Claude Models on Google Cloud (Anthropic managed)

Your new team uses Claude Models on Google Cloud (Anthropic managed), one of two Google Cloud offerings for Claude. Anthropic runs the Claude API, you reach it through the team's Google Cloud project, and Google Cloud takes care of access and billing.

**What to collect first.** Ask for the workspace ID. Nobody calls this offering without it. It is found in the Claude Console, and the person who set up the account should pass it to you.

**What role you need.** Callers need the IAM role `roles/claude.user` or `roles/claude.admin` on the project. The read-only role `roles/claude.viewer` does not include sending messages. For an application's service account, a grant looks like this:

```bash
gcloud projects add-iam-policy-binding my-project-id \
  --member="serviceAccount:my-app@my-project-id.iam.gserviceaccount.com" \
  --role="roles/claude.user"
```

**If your first call is refused with a permission error.** Verify the role, and verify that the service `claude.googleapis.com` is enabled on the project that you are calling. A role granted moments ago, or a service enabled moments ago, may not have taken effect yet.

**If your first call succeeds but seems invisible.** A teammate who opens the Usage page in the Claude Console right away may see nothing there. Usage figures can lag by a few minutes, so an empty page at that point is not a fault in your code.